An architecture firm reviews floor plans over video, and its in-house programmer wants participants in the firm's Linux app to sketch on a blank board and mark up drawings. She is unsure whether these count as one feature or two. In the Zoom Video SDK for Linux they are separate helper classes, as the API reference in the partner-built Zoom plugin for Claude shows. `IZoomVideoSDKWhiteboardHelper` is the whiteboard helper, and `IZoomVideoSDKAnnotationHelper` handles annotations.

The same group of helpers holds three more classes that she may meet while building. `IZoomVideoSDKCmdChannel` is the command channel, `IZoomVideoSDKCRCHelper` is the CRC helper, and `IZoomVideoSDKNetworkConnectionHelper` is for the network connection. The command channel's class name ends in `CmdChannel` rather than `Helper`, so a search for the word "Helper" alone would miss it.